**Trying a manifest fix before re-uploading to Admin Center**

An admin who has corrected the Claude Office add-in's manifest may want to confirm the fix works before uploading it again to M365 Admin Center. That is possible even where the add-in is already centrally deployed: when two manifests share an `<Id>`, Office loads the local one. The debug command in Anthropic's claude-for-msft-365-install plugin states this precedence and notes that it makes for a quick test. Installing a local manifest this way is called sideloading.